An engineering administrator is tired of telling each developer how to stop Claude Code from compacting near 400K tokens on models with a native million-token window. She wants one organization-wide rule. Managed settings handle this: she adds a `modelSettings` entry for each 1M model version, setting its auto-compact window, the fill level at which Claude Code compacts a conversation.

```json
{
  "modelSettings": {
    "claude-opus-5-5": { "autoCompactWindow": 1000000 }
  }
}
```

The managed entry replaces whatever size a developer saved for that model. It is not a lock, since a developer can still override it with the `--autocompact` flag or the `CLAUDE_CODE_AUTO_COMPACT_WINDOW` environment variable. If a computer runs the Desktop app and has no managed settings yet, she also sets `parentSettingsBehavior` to `"merge"` so Desktop's own policy still applies.